Which account should be assuming the IAM roles that were created when you connected an Amazon S3 bucket to Enterprise Frontier Safeguards (beta) on Claude Platform? It should be the Anthropic AWS account that your setup file named. If the file came from the Claude Console, the named account is `804820989669`. An `AssumeRole` call into those roles from some other caller doesn't fit the setup, and your Anthropic account team should hear about it.